Production traffic on Claude Models on Google Cloud (Google managed) should move only after you have looked at the destination's rate limits. Workloads depending on zero data retention (ZDR) should likewise wait until you have reviewed its data retention terms. Code that calls a regional or multi-region endpoint today raises another question, namely which location the destination uses. Each feature in your code also needs to be looked up for support. All four checks are part of migrating to Claude Models on Google Cloud (Anthropic managed).